## Pairing each tool request with its answer in a copied history

The Claude API refuses a conversation where the assistant's tool call was kept but the user turn holding its `tool_result` was dropped. Python applications that copy a streaming tool-runner session (beta) for later restarts therefore store both halves of each continued turn. One exception exists: a turn that stopped with `pause_turn` has no result turn, and `None` comes back, which must not be appended. The source of the result turn is `runner.generate_tool_call_response()`, which runs the tools and is called only when `stop_reason` is `tool_use` or `pause_turn`.

```python
if (reply := runner.generate_tool_call_response()) is not None:
    history.append(reply)
```